With the Owner on a long flight, a developer at a ski-resort lift-pass company needs the security review in claude.ai back on before a meeting. She normally records attestations there, yet the disabled page offers her no way to enable it, only a notice about asking an organization owner.

Her only access to the Security posture page comes from the **Security posture** row of a custom role. Neither setting in that row, **Can view** or **Can manage**, includes turning the page off and on, so she gets the notice and no **Turn on** button.

She does not have to wait for the flight to land. Although the notice names an organization owner, a Primary owner or a member whose custom role has **Owner access** can also turn the page on. She can ask any colleague who holds one of those roles in the organization.